**When a task needs Claude to work on a website**

Some tasks call for visiting a site, reading what is on the page, clicking through it, or completing a form. Claude can do all four in unified Claude, where chat and Cowork share a conversation (Pro, Max, and Ultra plans, and Team or Enterprise plans with **Chat and Cowork unified** enabled). To use your own Chrome browser, go through Claude in Chrome. The alternative is the browser built into Claude Desktop, which Claude can use only as long as the desktop app stays open.